**Q: Odd one. Claude works fine in our channels, but a few coworkers who DM it just get pointed to setup instructions. They've already connected their Claude accounts. We're on Slack Enterprise Grid. Why only them?**

Those coworkers are probably homed in a different Grid workspace from the one you paired with your Claude organization. On Enterprise Grid, one-to-one direct messages with Claude Tag follow each user's home workspace, not the paired workspace. Anyone whose home workspace falls outside the pairing gets the setup redirect in DMs, and connecting their account doesn't change that. Channels in the paired workspace aren't affected, which is why they work normally. Pairing the whole Grid instead of one workspace resolves it.